**Precedence, twice over: SDK clients and the `ant` CLI on Claude Models on Google Cloud (Anthropic managed)**

Two separate orderings decide which settings take effect on this platform, the Claude API that Anthropic operates behind a Google Cloud project.

The first ordering governs the beta SDK clients. For the project ID, a constructor argument beats everything; below it come `ANTHROPIC_GOOGLE_CLOUD_PROJECT`, then `GOOGLE_CLOUD_PROJECT`, and finally the project reported by Application Default Credentials, if that credential type has one. In the builder-style languages the explicit value goes here: Java chains `.project()` and `.workspaceId()` onto `GoogleCloudBackend.builder().fromEnv()`, C# sets `Project` and `WorkspaceId` on `GoogleCloudClientOptions`, and Rust calls `.project()` and `.workspace_id()` on `google_cloud::ClientBuilder::from_env()`.

The second ordering governs `ant`, Anthropic's command-line tool, and it decides which platform is used at all. The generic `GOOGLE_CLOUD_PROJECT` can feed an SDK client, yet by itself it does not move `ant` to Google Cloud. The switch happens when the Anthropic Google Cloud project, workspace ID or location is given, through a variable or a flag.

Even then, other credentials rank higher and win if present:

- `ANTHROPIC_API_KEY`, `ANTHROPIC_AUTH_TOKEN`, `ANTHROPIC_PROFILE`
- Anthropic's Workload Identity Federation variables: `ANTHROPIC_FEDERATION_RULE_ID`, `ANTHROPIC_ORGANIZATION_ID`, `ANTHROPIC_SERVICE_ACCOUNT_ID`, `ANTHROPIC_IDENTITY_TOKEN`, `ANTHROPIC_IDENTITY_TOKEN_FILE`
- the flags `--profile`, `--api-key-stdin` and `--auth-token-stdin`

All of these have to be removed. Running `ant auth status` shows which credential is active; the intended result is `Google Cloud`.